**Q: I keep hearing "Managed Agents" from people who build with Claude. I'm new to this. What is it, in plain terms?**

Claude Managed Agents is a suite of composable APIs from Anthropic for building and deploying agents that are hosted in the cloud and run at scale. It joins two things. The first is an agent harness managed by Anthropic, meaning the orchestration layer that decides when to call tools, how to manage context and how to recover from errors. The second is production infrastructure for state, memory, permissions and scheduled execution. Anthropic describes it as covering a range of designs, from single-task runners to complex multi-agent pipelines.